**Q: Our admin controls plugins and hasn't enabled the Engineering one. I assume that means I can't get Claude Cowork to write my on-call handoff yet?**

You can still do it. The Engineering plugin is optional for writing an on-call handoff brief in Claude Cowork. What the plugin adds is a head start: `/standup` and its other incident-and-ops skills are already structured to summarize a shift from the alert stream. If your admin manages plugins and this one isn't available to you yet, skip that step and use a plain prompt. Ask Cowork to cover the last 7 days of pages, customer-support escalations and production deploys, with each item's status, cause and what to watch. That prompt works without the plugin installed.